**Q: Where do I get the list of steps for a workflow run's progress bar?**

Read it from `workflow_run.created`, the first event of every workflow run in Claude Managed Agents (beta). A workflow run executes a multi-agent program the agent wrote, and this event lists the phases that program declares:

```json
{
  "type": "workflow_run.created",
  "id": "sevt_01abc...",
  "workflow_run_id": "wrun_01J8XkN5uT3vHpLqRfWdY2",
  "name": "Find change-of-control clauses",
  "description": "Reads each contract and lists those that have the clause.",
  "phases": [
    {
      "id": "wrph_01Kd3a1f3",
      "name": "Read the contracts",
      "description": "Reads each contract for the clause."
    },
    { "id": "wrph_01Kd3b7c9", "name": "Reconcile the findings", "description": null }
  ],
  "processed_at": "2026-10-09T14:01:45Z"
}
```

Each entry in `phases` has an `id`, a `name`, and a `description`, which is `null` when the workflow gives none. Store the list, because later phase events carry only the phase's ID. `phases` is always present but can be empty.